**Q: A coworker sent me a Claude Code mod from somebody online. It's just a little TypeScript function, so it runs in a sandbox and can't touch much, right?**

That belief is mistaken. Claude Code mods are not sandboxed. A mod, which is a TypeScript function that changes how Claude Code works, runs with the same access to your machine as Claude Code itself, however short the code is. Anthropic's advice is to install mods only from sources you trust, applying the same judgment you would use before installing any code on your computer. Decide whether you trust where this mod came from before you install it.